Cache writes on Claude Sonnet 5.6 are billed above the model's base input price of $2 / MTok, where MTok means million tokens. Storing tokens in the 5-minute prompt cache costs $2.50 / MTok, and storing them in the 1-hour cache costs $4 / MTok. A cache read on this model is far cheaper than either write, at $0.10 / MTok.